**Every time our router changes Claude models, preserved-thinking findings show up. Should I file them all as harness bugs?**

Sort them first, because a model switch on the Claude API yields two shapes of finding. In the first, the conversation is routed to a model that cannot read its thinking blocks. You see `model_binding_mismatch` entries and the request still returns 200. That is a routing decision for the product owner, not a defect. In the second, the switch triggers an edit to earlier content: the harness strips thinking blocks, for example, or a re-rendered system prompt or tool list persists and reaches Claude Fable 5.1 alongside blocks minted under the old text. Those are ordinary prefix breaks, and only this second shape is a harness bug.